`ant auth login` is a command whose profile the Anthropic Python SDK can use as a credential for the Claude API. It is one of three options that a client created without arguments resolves from the environment. The other two are the environment variables `ANTHROPIC_API_KEY` and `ANTHROPIC_AUTH_TOKEN`. With any of them in place, the Python code contains no secret.

```python
import anthropic

client = anthropic.Anthropic()
```